**Worked example: references and amendment history for a drug protocol**

Suppose a writer is finishing a drug protocol built on FDA-Clinical-Protocol-Template.md, from the clinical-trial-protocol skill in Anthropic's anthropics/healthcare repository. The protocol cites a journal article, relies on the manufacturer's product documents, and has been amended.

**The format.** Part 11, References, calls for relevant literature and citations for all publications referenced in the protocol text, in a consistent, standard, modern format. The choice might depend on the anticipated journal, such as N Engl J Med or JAMA. The writer takes the template's preferred option, the format of the International Committee of Medical Journal Editors (ICMJE).

**The article.** The template supplies a model journal citation to follow:

```
Veronesi U, Maisonneuve P, Decensi A. Tamoxifen: an enduring star. J Natl Cancer Inst. 2007 Feb 21;99(4):258-60.
```

It also gives models for a whole book, a chapter in a book, a web site and electronic mail.

**The product documents.** Product information belongs in the reference list as well. The template names the manufacturer's Investigator's Brochure (IB), the package insert and device labeling. For the IB, the writer records three things: the date accessed, the version number and the source of the product information.

**The amendments.** Changes of versions approved by the Institutional Review Board (IRB) go into the table at 10.4, Protocol Amendment History. The writer fills in its four columns, which are Version, Date, Description of Change and Brief Rationale. For the current amendment, the writer turns to the Summary of Changes table, which is located in the Protocol Title Page.